**Where to find Zoom Video SDK documentation for macOS**

A developer looking for Zoom Video SDK documentation for macOS has two starting links. For integration guidance, the docs are at https://developers.zoom.us/docs/video-sdk/macos/, while the index of API classes sits at https://marketplacefront.zoom.us/sdk/custom/macos/annotated.html. Both addresses are recorded as docs anchors in `macos-reference-map.md`, the macOS reference map that belongs to the video-sdk skill of the Zoom plugin. That plugin is partner-built, is a Claude plugin for planning, building and debugging Zoom integrations, and lives in the anthropics/knowledge-work-plugins repository on GitHub.